**Link button handler: three back-end steps**

The link button in Linked billing (beta, Claude Platform OAuth) triggers this sequence on your back end when a customer clicks it:

1. Create a `state` value and a PKCE code verifier, a random secret proving that your back end started the approval.
2. Send `auth.claude.com` a pushed authorization request, which passes the approval's details from the back end.
3. Redirect the browser to `https://auth.claude.com/oauth/authorize`, with your `client_id` and the `request_uri` that step 2 returned.